**Four stages in the life of a Claude Platform release**

Anthropic's release notes for July and August 2025 show features and models moving through distinct stages, and each stage asked something different of a developer.

*Beta* was the opt-in stage for some features. Search result content blocks launched in beta on July 3, 2025, enabled by the beta header `search-results-2025-06-09`. They served retrieval-augmented generation (RAG) applications, which supply Claude with passages from their own data. A tool could return search results with source attribution, and Claude cited those sources automatically.

*Leaving the header behind* came next. On August 8, 2025, search result content blocks came out of beta on the Claude API and Vertex AI, and `search-results-2025-06-09` was no longer required on those two platforms. Prompt caching saw a similar change on August 13, 2025, when the 1-hour cache duration stopped needing a beta header.

*Deprecation* gave notice that a model would go away. Also on August 13, 2025, Anthropic announced the deprecation of the Claude Sonnet 3.5 models, `claude-3-5-sonnet-20240620` and `claude-3-5-sonnet-20241022`. Their retirement date was set for October 28, 2025, and the recommended replacement was Claude Sonnet 4.5 (`claude-sonnet-4-5-20250929`).

*Retirement* ended service. Claude 2.0, Claude 2.1, and Claude Sonnet 3 were retired on July 21, 2025, and from then on every request to them returned an error.

The two model stages differ in consequence. A deprecation named a future date and a migration target, whereas a retirement turned requests into errors. Claude Sonnet 3 and Claude Sonnet 3.5 were separate models with separate dates: July 21, 2025 for the first and October 28, 2025 for the second.